The AI Companion Integration guide in the partner-built Zoom plugin for Claude states which Zoom AI Companion features can be reached by API and how. Meeting summaries and conversation archives come through the Zoom REST API. Meeting transcripts also use the REST API, by way of Cloud Recording. Real-time transcripts come through the RTMS SDK, and AI controls inside a meeting through the Meeting SDK. The AI Companion Panel is the exception: its API access is limited, to archive only.